Which settings does a pipeline need to manage an Anthropic organization without a login? A developer on a ski resort's lift-pass app is filling in her CI configuration. A person has already created, in the Claude Console, a federation rule with `oauth_scope: org:admin` targeting an `admin` service account.

The SDKs and the `ant` CLI read these variables for Admin API access through workload identity federation:

```bash
export ANTHROPIC_FEDERATION_RULE_ID=fdrl_...       # the org:admin rule
export ANTHROPIC_ORGANIZATION_ID=<org-uuid>
export ANTHROPIC_IDENTITY_TOKEN_FILE=/path/to/jwt
```

The second value is the organization's UUID. The third is a path to the job's JWT, and `ANTHROPIC_IDENTITY_TOKEN` is the alternative to it. `ANTHROPIC_SERVICE_ACCOUNT_ID`, the `svac_...` ID of the rule's target service account, is optional. A client constructed with no arguments handles the exchange. A JWT with a `jti` claim is accepted once by default, so the file needs a fresh one before each new process and each refresh.